"A drawing revision is not a counter," states the `quote-build` skill of Anthropic's Claude for Manufacturing plugin, where a counter is a customer's request to change an existing quote. A new drawing revision can change what every operation cuts, so it goes back to `rfq-to-quote` step 7 for a new geometry estimate and a new Gate 3, and the hours are derived again. The skill says pricing a new revision on the old revision's hours is the same mistake as pricing it on a superseded routing.